**Q: I maintain a script that parses the JSON from Claude Code's `--print` flag, and I'm tracing when the format changed. Which release was it, and why?**

Version 0.2.117. Claude Code's changelog labels it a breaking change: from that release, `--print` JSON output returns nested message objects. The stated reason was forward compatibility as new metadata fields are introduced.

The release also introduced three additions:

- the `settings.cleanupPeriodDays` setting
- the `CLAUDE_CODE_API_KEY_HELPER_TTL_MS` environment variable
- `--debug` mode

A parser written against output from a version earlier than 0.2.117 predates the nested message objects.